`default_config` and `configs` are two fields of the `agent_toolset_20260401` entry in a Claude Managed Agents agent's `tools` list. `default_config` is a hash, and the permission policy is set there, for example `{permission_policy: {type: "auto"}}`. `configs` is an array in which each element picks one tool by `name` and configures it, for example with `enabled: false`. In Ruby, this entry is passed to `client.beta.agents.create`.

```ruby
{
  type: "agent_toolset_20260401",
  default_config: {permission_policy: {type: "auto"}},
  configs: [
    {name: "web_fetch", enabled: false},
    {name: "web_search", enabled: false}
  ]
}
```